**An empty column where the Slack channel should be**

Marcus administers Slack for a construction company and wants to trace Claude costs back to where in Slack they started. Many rows in his export have no channel at all.

The field is `slack_channel_id` in the legacy Claude Enterprise report `GET /v1/organizations/analytics/user_cost_report`, called with a `read:analytics` key. It gives the Slack channel the usage originated from, and it is populated only when `slack_channel_id` is in `group_by[]`. After grouping, it is still null in three cases: usage outside Slack, some Claude Tag (Claude in Slack) usage that has no channel recorded, and usage recorded before channel attribution was enabled.

This report includes only cost attributed to a user account, so cost with no user account, such as Claude Tag usage in Slack channels, is left out. For new integrations, Marcus should use `GET /v1/organizations/analytics/cost`.